**Q: I always assumed that a 1M model in the Claude Agent SDK for TypeScript would auto-compact only near 1M. Why would my session compact at around 400K?**

That assumption is out of date. Version 0.3.334 of the SDK changed the per-model default of auto-compact, the automatic compaction of a conversation, to near 400K on most current 1M models. At that release the change was still rolling out, and it was already on with third-party providers, so not every setup got the new default at the same moment.

You can keep the 1M window. Set `autoCompactWindow` for the model in question under `modelSettings`. The value belongs to one model, so set it for each 1M model that should keep 1M.